`forceLoginOrgUUID`, the key that restricts sign-in to one organization ID, belongs in two places when developers in a HIPAA-ready Claude Enterprise organization use the Code tab of Claude Desktop. It goes in Claude Code's managed settings and also in the Claude Desktop policy. Setting it only in Claude Code's managed settings leaves an opening: a developer who already uses a Claude API key or a Claude Console account in Claude Desktop can keep running Code tab sessions with it.